A head of sales wants to ask about financial numbers from the messaging tool he already works in, though he is not on the finance team. Campfire, an accounting software provider that builds on Claude, described a plan aimed at people in his position.

As of Anthropic's case study of the company, Campfire's roadmap extended beyond accounting. It included plans to make Ember AI, Campfire's Claude-powered chat interface for natural language queries of financial data, available to heads of departments of non-finance teams, such as sales, engineering, and marketing. The route would be integrations with platforms like Slack. The case study says this is made possible because of Ember AI's conversational interface. The sales head should read it as a roadmap item: the case study describes it as a plan, not as a released feature.